"Engineering agent: issue → PR" appears among the archetypes, or starter patterns, in the examples bank of Anthropic's launch-your-agent skill for Claude Managed Agents. Two cookbooks back it: `CMA_orchestrate_issue_to_pr` and `fix_failing_tests`. Its v0, the version built first, takes an issue, fixes it, opens the pull request, and recovers when CI or review pushes back. The listed next directions are GitHub MCP plus a vault (a store for credentials), triggering from the founder's tracker, and a grounding pass on an unfamiliar repo first, following `explore_unfamiliar_codebase`.